**Q: My approval dialog for tool calls is pretty bare. Does the permission callback in the Python Agent SDK give me anything more to show people?**

Look at `ToolPermissionContext`, the context available in `can_use_tool` permission callbacks. Version 0.1.74 of the Claude Agent SDK for Python added five fields to it to enable richer permission prompts: `decision_reason`, `blocked_path`, `title`, `display_name` and `description`.

A helper that your callback calls with its `ToolPermissionContext` can display them:

```python
def show_prompt(context):
    print(context.title, context.display_name)
    print(context.description)
    print(context.decision_reason, context.blocked_path)
```

If your installed SDK is older than 0.1.74, upgrade first, because these fields arrived in that release.